Guessing from memory, the web developer at a public aquarium believes the connection between Claude and the feeding-schedule tool is "the old kind," and is about to follow the first update guide that seems close.

For an MCP tunnel in Claude Enterprise, guessing is risky, because steps meant for a different starting point can cut the tunnel off. The tunnel's own page settles the question. It is under **Organization settings > Tunnels** at https://claude.ai/admin-settings/tunnels. The developer notes four things there: whether a **Connect tokens** section exists, whether a **Beta** badge appears, whether a **Beta token** is listed, and what any banner says. Together these show what the tunnel runs now. Migration is needed when the tunnel isn't on a supported release or needs a later one, and what the page shows decides which steps apply.